One result from a search does not establish that the correct record was found, at least when the input was only a first name or a term with several close matches. In that situation the business owner should make the choice from a list of candidates, and Claude should not guess. Anthropic's Small Business plugin gives Claude this instruction in `use-zapier.md`, the file that guides its build-connector skill through testing a Zapier connection.